Plugin/bundle packaging refers to installable bundles that combine skills, servers, subagents, and configuration as a single artifact. The Skills Over MCP Working Group of the Model Context Protocol (MCP) project treats this topic as out of scope. Use cases have surfaced the need, but the charter says that it belongs to a broader packaging effort.